The Anthropic organization ID is a value that whoever creates the AWS KMS key for Claude customer-managed encryption keys (CMEK) needs to have. It is the UUID without the `org_` prefix. There are two places to copy it from. In the Claude Console, it is on the Organization page at platform.claude.com/settings/organization. In claude.ai, it is on the **Organization and access** page under **Organization settings**.